**Can I give my runs in skill-creator's benchmark.json labels of my own choosing? I assume the configuration field is just free text.**

It isn't free text. In the `benchmark.json` file of Anthropic's skill-creator skill, each run's `configuration` field must be either `"with_skill"` or `"without_skill"`. The `schemas.md` reference gives the reason: the viewer that displays benchmark results uses this exact string for grouping and color coding. Write one of the two values character for character, in lowercase with underscores:

```json
"configuration": "with_skill"
```

```json
"configuration": "without_skill"
```

The same two names appear as keys in the file's `run_summary` object, which holds the statistical aggregates for each configuration.